**How to Complete the "Your Personal AI Use Policy" Exercise**

"Your Personal AI Use Policy" is the exercise in "Putting It All Together", a lesson of Claude Academy's AI Fluency for Creative Work course that also includes a 12-minute video. The exercise gathers everything you have built into one living policy. Three questions anchor that policy: where AI fits and where it does not, what you disclose and to whom, and when you will revisit it.

Work through five steps.

1. **Decide the role of AI.** Go across your modes of work and settle what part AI plays in them. This answers the first anchor question, which covers the places where AI does not fit as well as those where it does.
2. **Set disclosure commitments by audience.** State what you will disclose and who will be told. This answers the second question.
3. **Name your revision triggers.** A revision trigger is something that will make you revisit the policy, and naming these answers the third question. The course gives a warning here: a policy without revision triggers goes stale silently.
4. **Stress-test the policy.** Run it against three real situations.
5. **Sign it.** The signature comes after the stress test.

Once the lesson is done, the next step in the course is a short assessment. Taking that assessment is how you earn your certificate for AI Fluency for Creative Work.